Typing `y` or `n` stopped working as a reply when Claude Code asks whether to delete an artifact, beginning with release 2.1.305. Deletion is now confirmed with 2. Either Enter or 1 leaves the artifact in place, while Esc cancels. These keys apply to the delete confirmation shown by the `/artifacts` command.